429 and overloaded errors call for a specific retry policy in an eval runner for a Claude app: back off between attempts, add jitter (random variation) to the wait, and cap how many attempts are made. Retrying with zero delay is the pattern to avoid. Under rate limits it multiplies cost without showing it, and it can escalate a single transient 429 into a torn-down batch.